**Two reports this morning with identical wording: one from a batch script calling the Messages API, one from a developer in Claude Code. Both say `Your IP address isn't in this organization's allowed range.` Same cause?**

Both come from IP allowlisting, a beta feature that limits an organization to trusted IP ranges. The script's request reached the Messages API from an address outside the organization's list, so it was rejected with a 403 `permission_error` carrying that message. The developer is blocked by a Claude Enterprise IP allowlist, which covers Claude Code when users sign in with their Claude account and shows the same text in a 403 API error.

In each case the connection's public IP address isn't on the relevant list. Connect from a listed network, or have the address added.